Each body of reference information gets its own Python constant in Anthropic's Claude support chatbot example for an insurer. General facts (company description, product list, business hours, customer service number) go in `STATIC_GREETINGS_AND_GENERAL`. Coverage details go in `STATIC_CAR_INSURANCE` and `STATIC_ELECTRIC_CAR_INSURANCE`. An abridged car insurance block looks like this:

```python
STATIC_CAR_INSURANCE = """
<static_context>
Optional coverages include:
- Rental car reimbursement
- Roadside assistance
- New car replacement
</static_context>
"""
```

What the three blocks share is the wrapper, an opening `<static_context>` tag and a closing `</static_context>` tag around the text.